# Import Inventory for a Go Program That Uses Claude with Tools

Three non-standard import paths can appear in a Go program that calls the Claude API with tools through the Anthropic Go SDK. The SDK requires Go 1.25+ and is organized around context-based cancellation and functional options.

## 1. `github.com/anthropics/anthropic-sdk-go/v2`

This is the SDK itself, fetched with `go get github.com/anthropics/anthropic-sdk-go/v2`. Once imported, it goes by the name `anthropic`, as in `anthropic.NewClient()`.

## 2. `github.com/anthropics/anthropic-sdk-go/v2/option`

Import this package when the API key is given in code:

```go
client := anthropic.NewClient(
	option.WithAPIKey("my-anthropic-api-key"),
)
```

A program that relies on the environment does not need it for the key. With no arguments, `anthropic.NewClient()` takes its default from `os.LookupEnv("ANTHROPIC_API_KEY")`.

## 3. `github.com/invopop/jsonschema`

A tool is a function that the application offers to Claude, and its input schema describes the arguments. This separate package can derive the schema from a tagged struct. The `json` tag names the field, and `jsonschema_description` supplies its explanation.

```go
type GetCoordinatesInput struct {
	Location string `json:"location" jsonschema_description:"The location to look up."`
}

var GetCoordinatesInputSchema = GenerateSchema[GetCoordinatesInput]()

func GenerateSchema[T any]() anthropic.ToolInputSchemaParam {
	reflector := jsonschema.Reflector{
		AllowAdditionalProperties: false,
		DoNotReference:            true,
	}
	var v T

	schema := reflector.Reflect(v)

	return anthropic.ToolInputSchemaParam{
		Properties: schema.Properties,
		Required:   schema.Required,
	}
}
```

The helper copies two values, `Properties` and `Required`, from the reflected schema into the SDK type. Because it is generic, one function serves every input struct in the program.

Standard library imports fill in the rest: `context` for the first argument of `client.Messages.New`, and `encoding/json` for tool inputs and outputs.